**Troubleshooting: an MCP client never reaches the login page**

These entries cover discovery problems in OAuth authorization between a Model Context Protocol (MCP) client and an HTTP-based MCP server, for MCP version 2026-07-28. PRM stands for Protected Resource Metadata, the document in which the MCP server names its trusted authorization servers.

**The client can't find the PRM document.** Check whether the 401 response's `WWW-Authenticate` header has a `resource_metadata` pointer. If it has none, the server must serve the document at a well-known URI. The client tries `/.well-known/oauth-protected-resource` plus the MCP endpoint's path, then that URL with the path left off. A server may offer the pointer and the well-known URI together.

**The client downloads the PRM document and ignores it.** Compare `resource` with the URL that the client connects to. RFC 9728 Section 3.3 forbids clients to use a document whose `resource` doesn't match, so publish the exact URL.

**The authorization server's metadata isn't found.** It can live at an OAuth 2.0 Authorization Server Metadata (RFC 8414) URL or an OpenID Connect Discovery URL. A client that handles only one kind is incomplete, since MCP clients must support both and try the URLs in the order that the MCP specification defines.

**The metadata loads and the client stops.** Two checks can cause this. If `issuer` is not identical to the issuer identifier used to build the metadata URL, the client must not use the document. If `code_challenge_methods_supported` is absent, the authorization server doesn't support PKCE and the client must refuse to proceed.

**The authorization URL has no `scope`.** This is expected when the challenge names no scopes and the PRM document has no `scopes_supported`. Otherwise the client should request the challenge's scopes, or, when the challenge names none, everything in `scopes_supported`.